**Can a Claude prompt cache entry last longer than five minutes in Go?**

*I always assumed prompt caching was fixed at five minutes. My Go job calls the Claude API about every twenty minutes with the same system prompt. Am I stuck?*

Five minutes is only the default TTL (time to live). The Anthropic Go SDK also offers a 1-hour TTL. To get it, skip the `anthropic.NewCacheControlEphemeralParam()` helper, which gives the 5-minute default, and write the struct literal with its `TTL` field set:

```go
System: []anthropic.TextBlockParam{{
    Text:         longSystemPrompt,
    CacheControl: anthropic.CacheControlEphemeralParam{TTL: anthropic.CacheControlEphemeralTTLTTL1h},
}},
```

Copy the constant carefully: `CacheControlEphemeralTTLTTL1h` really does contain `TTL` twice. A one-hour lifetime is longer than the twenty-minute gap between your calls.